A developer who already has an MCP (Model Context Protocol) server written in Python or Node.js, or built as an executable, can reach it from a chatbot client written in Rust. Two more things have to be in place first: a toolchain with Rust and Cargo at release 1.88 or later, and an API key from Anthropic for calling Claude. Together these make up the system requirements of the Rust version of the "Build an MCP client" tutorial (docs version 2026-07-28).